Batch processing on Claude Platform is the asynchronous way to run Messages API calls in bulk. A developer submits many requests together as a Message Batch, and the platform works through them without the application waiting on each reply in turn. Once processing is done, the batch holds exactly one result per submitted request, so a batch of 40 prompts produces 40 results. The unit inside the batch is still an ordinary Messages API request to a Claude model.